Rosa runs a bakery and has just installed Anthropic's small-business plugin from the GitHub repository anthropics/knowledge-work-plugins. Browsing its folders, she wonders where the reports she designs will be remembered, and why the place she finds looks blank.

The plugin's report-builder skill keeps a reference file, `reference/saved_reports.md`, for report definitions that the owner has already built. It holds definitions, meaning the spec of each report, so that a report can be run again later. The file ships empty. Its Reports section contains only this placeholder:

```
*No saved reports yet. The first one gets appended here after its first run.*
```

Rosa's empty file is therefore normal for a fresh install. The first entry is due only after her first report has run.